Field operations collaboration is scenario 4 of five in the Android Video SDK guide of the Zoom plugin, a partner-built Claude plugin in Anthropic's knowledge-work-plugins repository. The scenario has on-site staff sharing their camera feed with remote experts. It also covers capturing snapshots and logging, which are optional, by using the event timeline. The guide presents it as a high-level scenario for the Zoom Video SDK on Android.